**Q: In a Slack bridge for Claude Managed Agents, if a session has my routing metadata and runs on my agent ID, can I assume my bridge started it?**

A: You can't. Anthropic's Slack × Claude Managed Agents quickstart points out that `metadata` says where to reply without proving whose session it is. Anyone with credentials for the same Anthropic workspace can start a session on the same agent and choose their own `slack_channel` and `slack_thread_ts`. A handler that trusted those keys would post that person's text into your Slack channel using your bot token. Checking `session.agent.id` and `session.environment_id` is a useful first filter and no more than that, because agent IDs are not secrets.